An analyst at a biotech investment firm has been asked for a briefing on one disease by Friday. Her usual method is a spreadsheet filled by hand from trial registries, approval records, drug labels, and published papers.

The Drug research plugin in Claude Science fits this task because it builds a dossier on a disease or condition. It is part of the **Claude Science: Life sciences** set.

The plugin covers ChEMBL, ClinicalTrials.gov, Drugs@FDA, Open Targets, openFDA, and PubMed. From openFDA it covers drug labels, adverse event reports, recalls, shortages, and the National Drug Code Directory. With Drug research available in Claude, she names the condition and asks for a dossier on it. A follow-up about a recall or a shortage falls under the same plugin, through openFDA.